Wei added his analytics team's application inference profile to the model list by its ARN, and he had also configured effort settings for the model. Reviewing the setup, he notices that nothing in his entry says which Claude model the ARN stands for.

The missing piece in Claude Desktop on 3P with Amazon Bedrock is `behavesAs`. For an application-inference-profile ARN or a provisioned-throughput ARN listed in `inferenceModels`, an administrator should set `behavesAs` to the Claude model behind the ARN. Doing so makes `maxEffort` and `defaultModelEffort` apply to the model. It has a second effect that Wei should know about: sessions on the ARN then also assume that model's context window. He looks up which model backs the profile and names it in `behavesAs`. A readable name in the picker is a separate matter, handled by `labelOverride`.